A mobile developer dreads what follows a review comment: writing the correction, pushing it, and waiting for someone to look again. He wonders whether that round trip can be shorter. Graphite's AI code reviewer, which runs on Claude, targets this step. According to Anthropic's case study on Graphite, when the reviewer identifies an issue, the system automatically generates a fix suggestion, and the developer can implement it with a single click. Because the proposed correction arrives together with the finding, the traditional fix-and-review cycle, the repeated loop of fixing code and having it reviewed again, takes less time. The developer still makes the click that applies the change.